Signals about sales activity can be fragmented across calls, emails and a CRM (customer relationship management system). One plugin listing in the Claude marketplace on claude.com says that its product unifies these signals into a single coherent picture, and that Claude can reason over the result. The product making this claim through its listing is Sybill, a plugin for questions about sales calls, deals and pipeline.